Anyone who can read a Terraform plan file can read what the provider configuration contained, which is the reason for a firm rule in the Anthropic Terraform provider. Pasting a Claude API key or token into the configuration for a quick test puts it into plan files as well. Don't write either one in the provider block. Point the block at a profile by name with `profile`, or let the provider find the active profile.